**What "reference deployment" means for a Docker Compose MCP tunnel**

"Reference deployment" is Anthropic's label for the files that an engineer writes when setting up an MCP tunnel in Claude Enterprise with Docker Compose: the `.env` file, `docker-compose.yaml`, and the configs for the proxy and the tunnel client. These files define the tunnel stack that runs on your Linux host. The label carries a duty: the engineer who deploys the stack is responsible for adapting it to the security requirements of their own organization.